Seven ways of reaching an unsupported system are tried in order when a Claude for Manufacturing user says "we use SAP" or "can you reach our MES?". At the top is an MCP server from the vendor, followed by one from the community. Below those come a scoped API wrapper, a read-only database view and a Zapier bridge, then screen automation, treated as a last resort, or a scheduled export. The search ends at the highest tier that really works. This ladder belongs to the `custom-connector` skill.